Strict per-attempt scoring is the default in the `/claude-api hillclimb` flow for eval runners that retry failed cases. Under this rule, a case that failed at first and passed only on a retry is recorded as a fail. The owner of the Claude-powered app may decide to score such cases differently, but that is an explicit choice, and without it the strict rule applies. The flow asks at the start, while confirming that the eval runs, whether the runner retries at all.